"Not found" is all that a log-analysis tool gets when its developer tries a Claude Mythos model through the Claude API. A teammate remembers that retention problems show up as a 400, so they rule that cause out.

That rule has an exception. Some Claude models require 30-day data retention, and when a legacy zero data retention (Legacy ZDR) arrangement doesn't cover the model, the usual response is a 400 `invalid_request_error`. For Claude Mythos models, the response is a 404 `not_found_error` instead.

The 404 has a second possible meaning: you may not have access to the model at all. For that reason, ask your account team to confirm access first, and turn on retention only afterward. Once access is confirmed, the model can be called from a workspace with 30-day retention enabled, which applies to that workspace's requests to every model.